**Q: In the Claude Code VS Code extension, how do I save a chat as text, get into plan mode quickly, and turn a skill off?**

Each has a typed command, added in Claude Code 2.1.280 (September 22, 2026). Use `/export`, the Export conversation feature, to copy the conversation or save it as plain text. Type `/plan` to switch to plan mode, send a first planning prompt, or show the session's plan. For skills, `/skills` opens the Slash commands dialog, which that release extended to list each skill's source, its token estimate and whether it is on or off. Clicking changes the on/off state.